The legal-clinic cold-start-interview skill, from Anthropic's claude-for-legal repository, writes a law school clinic's context to one file:

```
~/.claude/plugins/config/claude-for-legal/legal-clinic/CLAUDE.md
```

Among the headings it fills in are `## Who's using this` and `## Available integrations`. Every other skill in the legal-clinic plugin reads from this file, as does every student who onboards with `/ramp`, so all of them work from the same understanding of how that particular clinic operates.